**CLI or SDK for defining agents in Claude Managed Agents? I don't want to pick one and end up on a different backend.**

There is a single backend. The `ant` CLI and the SDKs both drive the same Managed Agents endpoints, so the choice concerns your workflow.

For most users, the recommended workflow is to describe agents and environments in files, keep those files under version control, and sync them with:

```
ant apply
```

SDK methods such as `client.beta.agents.create` and `client.beta.environments.create` (Python and TypeScript) are available when you want to call the API from code. Managed Agents endpoints are in beta, and raw HTTP requests to them require the `anthropic-beta` header.